Hana has just inherited a Google Ads account for a dental practice from a departed colleague. She has no idea whether it was set up sensibly and wants a thorough check before changing anything.

An audit is what the `google-ads-account-health` skill in the HireOtto Marketing Skills plugin performs. Its scope covers eight areas of a Google Ads account:

- account structure
- campaign settings
- Quality Score
- match types
- negative keywords
- geography
- device performance
- Search visibility

The plugin, made by HireOtto and available in the Claude marketplace, reaches Google Ads through the Hireotto Google Ads connector at googleads.hireotto.com. Because `google-ads-account-health` looks at structure and settings as well as performance by location and device, it suits Hana's question about the account's overall condition.